A developer at a marketing agency is building an internal form where team leads choose how long a stretch of time a Claude spending cap covers. Her draft dropdown offers hourly, daily, weekly, monthly and quarterly, and she needs to know which choices are real.

The Claude API's beta Spend Limits API defines a spend limit's period with the type `BetaSpendLimitPeriod`, which is one of exactly three string values:

```
BetaSpendLimitPeriod = "daily" or "monthly" or "weekly"
```

Hourly and quarterly are not among them, so those two entries have no matching value and come out of the dropdown. The three remaining options map directly to `"daily"`, `"weekly"` and `"monthly"`, each written in lowercase. Any validation in her form can check a chosen period against that same set of three strings.